`StructuredOutputModel` subclasses, such as a `Person` class, need a manual construction step when a Claude API response is streamed through the Anthropic PHP SDK. The SDK's `MessageAccumulator` assembles stream events into a complete message, but `parsedOutput()` is `null` on that message. The object is built from the message's text block instead, held in `$block` below. `json_decode` turns the block's text into an array, and `fromArray` turns the array into the model object.

```php
$person = Person::fromArray(json_decode($block->text, true));
```